A climbing gym's waitlist service talks to Claude through the async client in Anthropic's Python SDK. Its developer pasted in a tool function from a synchronous example and wonders what has to change so that it matches the rest of the service.

For the beta tool runner, which executes functions when Claude calls them, two edits apply when the async client is in use. The decorator changes from `@beta_tool` to `@beta_async_tool`, and the function is declared with `async def` in place of plain `def`.

```python
@beta_async_tool
async def open_spots(class_name: str) -> str:
    """Count the open spots in a climbing class.

    Args:
        class_name: The name of the class
    """
    return str(4)
```

The count is returned as a string because numbers must be encoded that way. Code on the synchronous `Anthropic()` client keeps `@beta_tool` with an ordinary function.